**When Claude calls one of my own tools, my code sends the result back with a trimmed `tools` list to keep requests small. It works until the advisor is involved, and then I get a 400. Is that a bug?**

That 400 is expected. The Claude API advisor tool (beta `advisor-tool-2026-03-01`) lets the request's model consult a second model, and an advisor call can still be pending when your follow-up request goes out. This happens after `pause_turn`, or after `tool_use` in the same turn. While the call is pending, a request without the advisor tool in `tools` returns a 400, so leave its definition in place when you send that follow-up.

Trimming later carries a separate risk: removing the advisor invalidates thinking blocks already in the history, which can also return a 400. Remove it only in new conversations.